**Guide for security leads: what to preserve and what to destroy after an MCP tunnel compromise**

Your decision about evidence has a deadline. In the response to a compromised MCP tunnel in Claude Enterprise, the engineer deletes the tunnel stack's stored credentials so that a new install can't use the old certificate authority (CA) again. The replacement tunnel runs on new tokens and a new CA.

**Preserve.** If your team needs evidence, have one copy placed in encrypted offline storage before any deletion starts. That copy is kept throughout the cleanup and after it.

**Destroy.** The deletion covers the install's stored credentials, your own CA if you deployed one, and each other backup. Backups are deleted when no install uses the CA.

The location of the material depends on how the stack was installed.

*Helm* keeps it in Kubernetes Secrets:

| Material | Secret |
| --- | --- |
| Connect token | `tunnel-connect` |
| Setup token | `tunnel-setup` |
| Your own CA | `tunnel-ca` |
| Your own server certificate | `tunnel-tls` |
| CA and server certificate that setup stored | `mcp-tunnel` |

Treat these names as a starting point for the inventory. Replacing a connect token or your own CA changes a name, so ask the engineer for the names found in the cluster.

*Docker Compose* keeps it in the `data/` directory of the install. The engineer first removes the daily renewal, unless the directory is going to be reused, and then runs:

```bash
sudo rm -r /path/to/mcp-tunnel/data
```

When you approve this command, confirm that it has the full path of the install's own directory. The full path protects other directories named `data` from deletion.